**Troubleshooting a weak call prep sheet in Claude Cowork**

A prep sheet is the document Claude Cowork writes before a sales call. Each entry below pairs a common complaint with its fix.

**The sheet only retells past calls.** Ask for what to do next. Requesting "the two or three asks I should make" changes the output from a recap into a plan for the call.

**Objections are listed with nothing to say back.** Ask for the likely objections "with our response." Each pushback then comes paired with a line taken from what already worked on the transcripts.

**Contacts or buying signals look out of date.** Check the connectors, which link Claude to your systems, one per tool. This workflow uses Salesforce and Google Drive, with Apollo as an optional third. Apollo brings in recent intent signals and contact changes, which keeps the sheet current. You control the permissions and access.

**The layout or tone doesn't suit you.** Drop an example you like into the working folder, the folder on your machine that Claude reads from. Claude matches its structure and voice.

**You can't tell which parts to check.** Add this to the prompt so you know where to look first during review:

```
flag anything you're not confident about
```

**You repeat the same corrections every time.** A plugin skill such as `/call-prep` from the Sales plugin is a starting point. Customize it with your own practices, or save the finished work as a skill of your own:

```
Make what we've done in this task so far into a skill, or edit the /call-prep skill with my feedback.
```